The agent behind a marathon organizer's course-logistics tool is saved on Claude Managed Agents with a raised reasoning level:

```json
{"id": "claude-opus-5-6", "effort": "high"}
```

For one race, the developer starts a session with a `model` override whose only purpose is to choose where requests are served:

```json
{"id": "claude-opus-5-6", "inference_geo": "us"}
```

Since the model ID is identical, the developer assumes the reasoning level comes along. It doesn't. A per-session override replaces the agent's `model` object in full, so the agent's `effort` isn't carried over, and this session runs at the default effort level of the override's model, `claude-opus-5-6`.

The assumption may come from agent updates, where an omitted `effort` is kept when the `id` is unchanged. Session overrides have no such exception. Adding `"effort": "high"` to the override keeps the level; one that the model doesn't support returns a 400 error.